# Self-test: five short problems on Claude API user profiles

User profiles let Anthropic tell apart the Claude API traffic of your end customers, the customers who use Claude through your product or platform. Try each problem before reading its answer.

**1. A firm calls the Claude API for a tool that only the firm itself uses. How many user profiles should it create?**

None are needed. Whether an organization needs user profiles depends on who the requests are for, and here only the company itself uses Claude.

**2. You provide details about an end customer while creating a profile. Which of them can be read from the profile's ID?**

None. Anthropic assigns an opaque ID that holds none of the details you provide.

**3. Your team uses Claude through a cloud platform and wants to offer end customers zero data retention (ZDR). What comes first?**

Ask your account team whether you can offer ZDR before you plan on it. For user profiles in general, start with Anthropic's separate guidance for cloud platforms.

**4. You offer end customers ZDR in promptable offerings on certain models, and half of your profiles still aren't created. Is the ZDR step blocked?**

It isn't. You can start that step before you finish creating profiles and checking that requests carry their IDs.

**5. What does your organization accept in order to offer Enterprise Frontier Safeguards (EFS) to end customers?**

It accepts the EFS terms.